Consider the third request of a tool loop on the Claude API. The reasoning that Claude wrote in requests one and two arrives as input: it takes context window space and is charged as input tokens. The reasoning Claude writes now, in request three, also takes window space but is charged as output. Only that freshly generated thinking counts against the `max_tokens` value of the request, and thinking from the turn's earlier requests does not.